**Q: We revoke at `auth.claude.com` by `user_profile_id` today. If I port that job to the Claude API's unlink endpoint, will it end more or fewer connections?**

It ends the same ones. In Linked billing, a connection ties a customer's Claude organization to their user profile in your organization. A revocation request that sends `user_profile_id` ends every connection of your app on that profile, including one that the customer made after you stored your IDs. `POST /v1/user_profiles/{id}/unlink` on `api.anthropic.com` covers the identical set: all connections, on that profile, of the app whose client ID you send in `oauth_app_id`.

What changes in the port is the credential, which becomes your operator service account, plus the beta header `user-profiles-search-2026-08-30`. Claude Platform OAuth is a Beta Service, so behavior can change, and it might not be suitable for production use.